The `id` field of a `slack_channel` object identifies a Slack channel within the Claude Tag API, the Claude Enterprise beta for managing Claude Tag (Claude as a teammate in Slack). Requests that change the channel's Claude Tag settings send this `slch_...` value, not Slack's channel ID. In this excerpt, the ID to send is `slch_011CZkZmRt4vNq8sHbYw2KdX`:

```json
{
  "type": "slack_channel",
  "id": "slch_011CZkZmRt4vNq8sHbYw2KdX",
  "slack": {
    "workspace_id": "T01ABCD2EFG",
    "channel_id": "C05HJKL6MNP"
  }
}
```